A 400 error while inviting someone to a Claude Enterprise organization can mean that every purchased seat is taken, on a plan whose seat pool is finite. The Admin API fails the call and makes no purchase. Callers also cannot pick the tier: the lowest one with room supplies the seat automatically, and no request parameter selects a seat or tier. Both behaviors belong to the create-invite endpoint, `POST /v1/organizations/invites`.